**Renaming an RBAC Group in a Claude Enterprise tenant**

Changing the name of an RBAC Group through the Claude organization API takes a POST request to that group's own path, with its ID in place of `{rbac_group_id}`. The group's origin matters, because groups with source type `"scim"`, the ones an identity provider has provisioned, are closed to modification through the API. The operation that performs the rename is Update RBAC Group:

```
POST /v1/organizations/rbac_groups/{rbac_group_id}
```